# Questions a Portfolio Manager Might Ask About Claude for Financial Services

**What does the product do?**
It supplies AI assistance for research, analysis and documentation in finance. Users rely on it to finish research tasks, construct financial models and produce investment documentation.

**When is it a good fit?**
Claude for Financial Services works best when you must process large volumes of financial information and deliver analytical outputs from it.

**Can it help after an investment is made?**
Yes. Portfolio monitoring is one of the workflows it supports. Claude can track performance metrics, compare actual results to budgets and create standardized reporting.

**Where would I get a fair value estimate for a holding?**
Use the Morningstar Connector. A Connector is an integration between Claude and a financial data provider. Morningstar's offers investment research, fair value estimates, economic moat ratings (assessments of a company's competitive advantage) and proprietary analytical metrics.

**Which written documents can it prepare?**
In Word, Claude produces portfolio update letters and generates market research summaries. It also drafts investment memos and committee presentations, and it creates due diligence reports with structured findings.

**How might these pieces fit together?**
Suppose you are preparing an update on your holdings. You could ask Claude to compare actual results with budget and set the figures out as a standardized report. Fair value estimates and moat ratings could come from Morningstar. Claude could then produce the portfolio update letter as a Word document, drawing on both the report and the Morningstar data.